**Q: My database has so many tables that pasting the full schema into each Claude prompt isn't practical. How do I still get SQL out of plain-English questions?**

Retrieve only the parts of the schema that matter for each question. The Claude Cookbook's Text to SQL guide (Python, published September 23, 2024) uses Retrieval Augmented Generation (RAG) for this: when a database grows too large or complex to include whole, the application looks up the schema entries most relevant to the user's question and sends just those to Claude.

In the guide, each column's table, name and type is embedded with the VoyageAI `voyage-2` model and stored in a small vector store. The question is embedded with the same model, the closest columns are selected by similarity, and they take the place of the full schema in the prompt.